Wei pastes a text file of past findings into every run of her circuit-board design-review agent so that it stops repeating the same mistakes. She wants to retire the file. Her Claude Managed Agents sessions run on a self-hosted environment, through Claude Models on Google Cloud (Anthropic managed).

The feature that replaces such a file is a memory store, which is in beta and carries prior mistakes, project conventions and domain context across sessions. Her current combination can't use it: on Claude Models on Google Cloud (Anthropic managed), memory stores aren't supported for sessions on self-hosted environments. Moving to Claude Platform on AWS would not help, because sessions on self-hosted environments can't attach memory stores there.

Both restrictions concern sessions on self-hosted environments. To use a store on either platform, Wei needs sessions that don't run on one, with `agent-memory-2026-07-22` as the beta header on memory store calls.